You may not have to touch your headers when adding a custom retry after a Claude refusal. Check two things. First, is the platform the Claude API, Microsoft Foundry, Claude Platform on AWS or Claude Models on Google Cloud (Anthropic managed)? Second, does the Messages API request already send `server-side-fallback-2026-06-01` or `server-side-fallback-2026-07-01`? If both answers are yes, the beta requirement for fallback credit, which reduces what the retry on another model costs, is met. On Amazon Bedrock, Amazon Bedrock (bedrock-runtime) and the Google managed offering, neither header is a listed choice.